**I'd like our team channel to announce every new version of an agent. Can a webhook do that without noise from other edits?**

`agent.updated` fits well. In Claude Managed Agents (webhooks in beta), it fires when a new version of the agent is published, and an update that doesn't create a version triggers nothing. Every delivery of that type therefore corresponds to a published version.

It belongs to a family of four that track the lifecycle of agent resources in your workspace: `agent.created`, `agent.updated`, `agent.archived` and `agent.deleted`. Don't confuse these with the agent events delivered on a session's event stream, which are a separate set. To put details in the announcement, fetch the agent with `GET`. That doesn't apply to `agent.deleted`, which leaves no object behind.